The CFO and tax counsel are the people who choose between hiring through an employer of record (EOR) and setting up a legal entity. Claude's task is to hand them a structured framing document with enough precision for them to make that call, and not to make it on their behalf. This division of labor is set by Step 2 of `international-expansion`, a skill in Anthropic's employment-legal plugin (claude-for-legal repository).